Mei has inherited an account that her company has been courting for a year. When she asked Claude Cowork for a brief, she mentioned only news and public filings, and the page treated the company as a stranger, with no word of the earlier conversations.

The fix is to combine internal and public sources in the prompt. Naming an internal source such as Salesforce alongside public ones such as the 10-K and LinkedIn makes the account brief open with where the seller left off and then layer public signals on top, not the other way around. Mei adds the Salesforce connector so that Claude works directly with her CRM, then writes the source line this way:

```
Pull from Salesforce, recent news, the 10-K, their exec LinkedIn posts, and our last call notes.
```